**Auto mode in coding products built on Claude Sonnet 5**

Auto mode is an example of an autonomous feature, one that lets a coding agent proceed with less human input. Adding such features and cutting the number of interactions required from users are recommended for coding products on Claude Sonnet 5 that aim to maximize both performance and token efficiency. The reason is that token usage and behavior can differ between autonomous, asynchronous agents with a single user turn and interactive, synchronous agents with several.